A game studio uses Claude to draft character dialogue and wants to hold the encryption key in an Azure vault created years ago. Nobody remembers how that vault was configured.

Customer-managed encryption keys (CMEK) for Claude place two requirements on an Azure Key Vault's authorization and deletion settings. RBAC (role-based access control) authorization must be on, and so must purge protection. This Azure CLI command shows both:

```bash
az keyvault show --name <your-vault-name> \
  --query "{rbac:properties.enableRbacAuthorization, purge:properties.enablePurgeProtection}"
```

The `rbac` field, which reads `enableRbacAuthorization`, must be `true`. The `purge` field, which reads `enablePurgeProtection`, must also be `true`. If `purge` comes back `false` or `null`, the studio turns on purge protection before going further. That change is permanent, because purge protection can't be turned off again.